Rosa manages events for a small nonprofit. Before each board meeting she opens a dozen documents and two work apps, copies pieces into a chat window, and pastes the answers back into a report by hand. She wants to hand over the whole job and get a finished report.

Claude Cowork is built for this kind of work. It takes on a whole task across a person's files and connected tools and delivers finished work. Cowork reads from Rosa's folders and from the services she connects, carries out the job over many steps, and saves the result somewhere she can open it. Because her documents are files on her computer, she uses the Claude desktop app, selects Work in a folder in the chat bar, picks the folder, and describes the report she needs.